**Code review: moving a document pipeline to Claude Opus 4.7**

The pull request updates a project's own settings file, which feeds its Claude API requests. The keys belong to the project.

```yaml
# before
model: claude-sonnet-4-20250514
beta_header: context-1m-2025-08-07
# after
model: claude-opus-4-7
effort: xhigh
```

**Comment 1, on the removed header.** Dropping it is right. The 1M context beta was retired for Claude Sonnet 4 and Claude Sonnet 4.5 on April 30, 2026, so the header had become inert there, and anything beyond 200k tokens returned an error. The migration targets named with that retirement were Claude Sonnet 4.6 and Claude Opus 4.6, which provide the 1M window with no beta header and at standard pricing.

**Comment 2, on the model.** Claude Opus 4.7 is priced like Claude Opus 4.6, at $5 / $25 USD per million tokens. Compared with Opus 4.6 it has an updated tokenizer and breaking API changes. Please confirm you read the migration guides.

**Comment 3, on scanned pages.** Claude Opus 4.7 raises the image maximum to 2,576 pixels on the long edge, from 1,568, automatically and without a beta header. That helps document analysis, but image tokens could reach about 3x the count on prior models. Update the cost estimate.

**Comment 4, on `xhigh`.** The value is valid on Claude Opus 4.7 with no beta header, and it ranks between `high` and `max`. Its tuning targets agentic and coding tasks longer than 30 minutes with multimillion-token budgets. Our per-document calls are short, so explain why we need it.